**A "show your work" panel in a budgeting app**

The designer of a household budgeting app wants a collapsible panel showing how Claude arrived at a savings suggestion. The developer plans to switch reasoning on, leave the rest of the request as it is, and assume the panel will fill itself.

Two parts of Claude's thinking configuration, set through the `thinking` field on the Claude API, affect that plan. The configuration has display defaults, so the developer should learn what the default is before designing a panel around what comes back. Thinking also brings limits of its own that apply to the request, so the existing request has to be checked against them. The Thinking configuration reference on Claude Platform covers display defaults and limits, along with what each model does with each `thinking` value.